A company running three Anthropic organizations might prefer to maintain one encryption key in its cloud rather than three. On Claude Enterprise and Claude Platform this is possible, and the key then holds all three Anthropic organization IDs, one for each organization relying on it. Such a key is a shared key under customer-managed encryption keys (CMEK), the feature where your key wraps the data keys that encrypt your stored data.